Claude Tag lets Claude, as a member of a Slack workspace, do more than post replies in a thread. Claude can take action directly in the team's tools and also in an individual user's own tools. Connected tools are not a requirement, though: with none connected, Claude can still do useful work in any place it has been added.